Redrawing the system diagram for a crossword-clue generator, a developer pencils in a second box for "quick" requests, guessing they travel to a separate service with its own data rules.

The extra box is unnecessary. Fast mode uses the same Messages API endpoint, `/v1/messages`, with faster inference, so zero data retention (ZDR) applies regardless of the speed setting. Fast mode is ZDR eligible, and restrictions apply to Covered Models. The Python request below, to Claude Opus 5.5 on the Claude API, has the same ZDR standing whether or not the `speed` line is present:

```python
client = anthropic.Anthropic()

response = client.messages.create(
    model="claude-opus-5-5",
    max_tokens=1024,
    speed="fast",
    messages=[{"role": "user", "content": "Write ten clues for a river-themed grid"}],
)
```

What the line does change is throughput, up to 2.5x higher output tokens per second, and cost, since fast mode has premium pricing.